Requests such as "check in with me on Mondays," "set up reminders," or simply "remind me" are handled by a dedicated skill in the Recruiter BFF plugin for Claude. Besides reminders, it arranges scheduled scans, and it gives an explanation of what would be needed to make a job search fully automatic. That skill is job-search-automation.